**Our Microsoft 365 write tools in Claude are blocked by default and nobody has touched them. They stay off until an admin acts, right?**

Not indefinitely. For work or school accounts, write tools (the Microsoft 365 connector tools that let Claude send, create, or change things) that are still blocked by default will be turned on, on or after December 9, 2026, and set to Needs approval. The exception depends on an explicit admin choice: if your admin has set those tools to Blocked, or has set the whole connector to Blocked, they aren't switched on. An organization that wants the tools to remain off should have its admin select Blocked and not count on the default state.